**Q: My guess is that `/debug` in Anthropic's Engineering plugin looks at recent deploys while it's narrowing the problem down, before it forms hypotheses. Is that the order?**

Yes. Checking recent changes belongs to Step 2, Isolate, while forming and testing hypotheses belongs to Step 3, Diagnose. In the Isolate step, the `/debug` skill from the knowledge-work-plugins repository gives Claude three jobs. It narrows down the component, service, or code path involved. It checks recent changes, which the skill lists as deploys, config changes, and dependencies. It also reviews logs and error messages. Isolate follows Step 1, Reproduce, where expected versus actual behavior, reproduction steps, and scope are established.